**How long to wait before retrying a Zoom API call**

Exponential backoff with jitter means that each retry waits longer than the last, up to a ceiling, with a small random amount added. In the Zoom plugin's reference on distributed meeting creation with fallbacks, the ceiling `maxMs` applies to `baseMs * 2 ** attempt`, and the random amount is kept under both 250 ms and one quarter of that capped delay:

```ts
const exp = Math.min(maxMs, baseMs * 2 ** attempt);
const jitter = Math.floor(Math.random() * Math.min(250, exp / 4));
```

These two values are summed by the helper `backoff(attempt, baseMs, maxMs)`.